An accessibility-audit service stores two values for its agent, an ID and a version number, yet its session code passes only the ID. The agent also declares an external tool server whose credentials have to be supplied.

Claude Managed Agents accepts both in one call. In the Claude PHP SDK (1.0.0+, `beta` namespace), a typed parameter names the agent by ID and version in place of the plain `$agent->id`:

```php
use Anthropic\Beta\Sessions\BetaManagedAgentsAgentParams;

$session = $client->beta->sessions->create(
    agent: BetaManagedAgentsAgentParams::with(
        id: $agent->id,
        version: $agent->version,
    ),
    environmentID: $environment->id,
    asyncTools: ['type' => 'enabled'],
    vaultIDs: [$vault->id],
);
```

The class comes from `Anthropic\Beta\Sessions`. `vaultIDs:` is an array of vaults, the stores holding credentials for the agent's MCP server URLs. The agent must already exist before the session is created.